Finding exploitable vulnerabilities in an application and then learning how to fix them are the two jobs that one Claude Marketplace offering combines. Mythos does the hunting, working against a live build of the customer's application, and the vendor then writes custom remediation recommendations for the vulnerabilities that can be reproduced. Both the harness that Mythos works with and the recommendations come from Chainguard, according to its listing.